**Does a Claude system prompt need a paragraph listing the available tools?**

No. Developers sometimes write a passage in the system prompt that walks through each tool and repeats what it does, but on the Claude API the tool schemas already appear in the rendered request. The repeated description only inflates the prefix, the leading part of the request that is sent on every call. Passages of this kind are called tool recaps, and removing them is one of the input-token reductions in a Claude API cost review.